# Worked example: a Desktop Code tab workflow reaches the usage limit

Priya starts a codebase audit as a Claude Code dynamic workflow, a script that runs many subagents. She uses a local session that she opened herself in the Desktop Code tab, on Claude Code v2.1.319, the minimum version for pausing there (elsewhere the minimum is v2.1.271). She is signed in with a claude.ai subscription without usage-based billing, `autoContinueAtUsageLimit` is on, and **Auto-continue when limits reset** is still checked.

Partway through, several agents hit her claude.ai usage limit. The reset is three hours off and the run has not waited before.

1. The run pauses. The affected agents wait instead of failing, and nothing new starts.
2. The Code tab shows `Paused at usage limit`. A waiting run's progress line in the task panel and the `/workflows` header show when the limit resets.
3. Priya leaves the app open, which the run needs in order to continue.
4. The three hours don't trigger a stall restart. The stall window, the time Claude Code waits for an agent's output before ending an attempt, excludes usage-limit waits, as it excludes waits on the agent's own tool calls.
5. Shortly after the reset, the waiting agents run again and the audit proceeds on its own.

The result would have differed in other Code tab setups. The affected agents would have failed, with no pause, in an SSH, WSL, or scheduled task session, in a session started from Remote Control or through a corporate launcher, or with `CLAUDE_CODE_DISABLE_NONESSENTIAL_TRAFFIC` set. A version older than v2.1.319 would have failed them too.